**Upgrade note: changing the fallback credit token from a string to an object**

Fallback credit, a beta feature of the Claude API, lets an application take a refused request to another model without paying a second time to cache the conversation. The retry carries a credit token from the refusal, and the API accepts that token in two forms: a string or an object.

**The prerequisite.** An object token is accepted only on a request that carries the feature's beta:

```text
anthropic-beta: fallback-credit-2026-07-01
```

Ship the object form without that beta and the retry fails with a 400 `invalid_request_error`:

```text
fallback_credit_token: Input should be a valid string
```

You have two ways out. Add the beta to the request, or go back to sending the token as a string.

**Checking the change.** The refused request and the retry should carry the same betas, because a beta present on only one of them can fail the match with the same message that a body difference produces. Before rollout, log the body and the `anthropic-beta` header of each request, which gives you four items to compare. A new serializer may reorder keys or change indentation. Neither affects the match, so ignore those differences and look for fields, messages or betas that changed.

**When the cause is still unclear.** In a test, send the token with `mode: "best_effort"` and read `reason` in the response. Budget for it, because the API bills that request.